The basic custom tool loop of Claude Managed Agents (TypeScript SDK, beta namespace) reads one event stream and handles each `agent.custom_tool_use` event by its `evaluated_permission`. It has a safety pitfall: when an interrupt closes a call before the tool has started, the loop executes the tool anyway. The approval wait on an `"ask"` call is one such window, since the interrupt can land while a person is still deciding. The reference custom tool loop handles this case. It keeps each call's state from the session's own events and needs `@anthropic-ai/sdk` 1.19.0 or later.